**I thought nothing in a project's `env` block applied until I trusted the folder. Is that true for every variable in Claude Code?**

That rule has an exception. Claude Code classifies some environment variables as safe, for example those for model selection, timeouts and limits, and feature toggles. It applies these at startup from the `env` key of every settings file: user, project (`.claude/settings.json`), local (`.claude/settings.local.json`) and managed. A safe variable in a project file therefore takes effect without waiting for the trust dialog.

The exception doesn't extend to the variables that project and local settings are barred from setting, such as `CLAUDE_CONFIG_DIR` or `CLAUDE_CODE_DISABLE_FILE_MENTIONS`. Those stay unavailable from project and local files. Other project and local `env` values apply after you trust the workspace, or at startup in `-p` mode.